At a logistics firm that runs Claude in Outlook and Excel through Amazon Bedrock, staff keep reporting that one tool in their list won't connect. The admin, Tomasz, finds it is the entry pointing at `microsoft365.mcp.claude.com`, and he has spent an afternoon hunting for the setting that fixes it.

No such setting exists. That address is the Microsoft 365 connector that Anthropic hosts, and it isn't supported in the Claude for M365 Office add-ins on a third-party platform, meaning deployments through Amazon Bedrock, Google Cloud Vertex AI, Microsoft Foundry, or an LLM gateway. When it is listed in `mcp_servers`, the add-in setting that lists MCP connector servers, users can't connect to it, and nothing on the organization's side changes that. Tomasz should remove the entry and leave the connector out of `mcp_servers`.